Marta owns an architecture firm's Claude organization on the Enterprise plan. She put the shared drawings folder on the allowed list and locked it against edits, yet a colleague's Claude Desktop session in the Code tab ran a shell command that renamed files inside it.

The lock she used is the "Read only" mark, part of the workspace folder control in Organization settings > Capabilities (beta, Claude Desktop 4.29.0 or later). That mark stops Claude's file tools from changing files in the folder, and it covers those tools only. In the Code tab, commands, MCP servers and hooks can still change a read-only folder, and they can reach other folders too. Marta can count on the mark to restrain Claude's file tools, but she should not treat it as protection against those three routes.